# Design note: storing outcomes from Claude API Message Batches

**Context.** A service submits groups of requests as Message Batches and stores what the Claude API's Retrieve Message Batch results endpoint returns. The type names follow the beta API reference.

**Record shape.** One stored record corresponds to one `BetaMessageBatchIndividualResponse`. That object has just two fields, the string `custom_id` and the `result` of type `BetaMessageBatchResult`. The result has three possible kinds of content: a Message output after successful processing, an error response after failed processing, or a reason such as cancellation or expiration when processing was not attempted. The table's output and error columns are both nullable for this reason.

**Output column.** It is filled when the result is a `BetaMessageBatchSucceededResult`, recognized by `type: "succeeded"`. The model's output is in `message`, a `BetaMessage`, and the service stores that object whole.

**Error columns.** They are filled when the result is a `BetaMessageBatchErroredResult`, recognized by `type: "errored"`. The name `error` occurs twice in this structure:

```text
result.type              "errored"
result.error             BetaErrorResponse
result.error.type        "error"
result.error.error       BetaErrorObject
result.error.request_id  string or null
```

The column for `request_id` accepts null, since the API may return null there.

**Error kinds.** The inner `BetaErrorObject` has nine variants, and the service accepts all of them:

1. `BetaInvalidRequestErrorObject`
2. `BetaAuthenticationErrorObject`
3. `BetaBillingErrorObject`
4. `BetaPermissionErrorObject`
5. `BetaNotFoundErrorObject`
6. `BetaRateLimitErrorObject`
7. `BetaGatewayTimeoutErrorObject`
8. `BetaAPIErrorObject`
9. `BetaOverloadedErrorObject`

The outer `result.error.type` is `"error"` and does not distinguish these variants, so reports that group failures read the inner object.